The earnings-analysis skill in Anthropic's anthropics/financial-services repository lists six items to cite in every earnings update. They are the earnings release with its date and URL, the 10-Q filing with its filing date and EDGAR link, the earnings call transcript with its date, the investor presentation or supplemental materials if available, the provider of consensus estimates (Bloomberg, FactSet, etc.) with a date, and prior guidance from the previous quarter's materials.